Deepak inherited a backlog of eighty requests for an invoicing product, and his director will ask why each item sits where it does. One more proposal, entering a new market, has a payoff nobody can size.

For the eighty requests, the roadmap-update skill in Anthropic's Product Management plugin points to RICE scoring, which rates every initiative on Reach, Impact, Confidence and Effort and computes (Reach x Impact x Confidence) / Effort. The skill recommends RICE when a quantitative, defensible prioritization is needed, and calls it good for comparing a large backlog of initiatives. Deepak can show the director the four inputs behind every rank.

The new-market proposal is a different case. According to the skill, RICE is less good for strategic bets where impact is hard to estimate, and Impact is one of the numbers the formula multiplies.